During a code review, a team lead spots an environment file committed to the repository. It contains the secret that a monitoring daemon uses to reach a Model Context Protocol (MCP) server.

That value is a client secret for the MCP OAuth Client Credentials extension. It is long-lived, and anyone holding it can silently authenticate as the application until it is rotated. Four practices reduce the risk:

- Keep secrets in a secrets manager, never in source code or in environment files checked into version control.
- Rotate them on a regular schedule, and immediately after any suspected compromise.
- Scope credentials to the minimum permissions required.
- Prefer JWT assertions (tokens signed with the client's private key) when possible, since they are short-lived and the signing key is not transmitted.

If the lead suspects exposure, rotation comes right away.